Running every verification check through one command, without the text of that command's code taking up Claude's context, is possible in Claude Code. Claude executes the file rather than reading its contents in, so the tooling travels with the procedure that uses it. The mechanism is a script placed inside a skill's folder, such as a `check.sh` that runs all the gates.